Lag and browser issues can occur when a very large repository is used as context for a design. To avoid them, consider linking the repository from Claude Code, where designs can also be created on desktop or in the terminal with `/design`. This advice addresses the large codebases limitation of Claude Design, the Claude feature that generates a working design on a canvas from a conversation. It applies to very large repositories in particular.